**Thorn's Safer and the Internet Watch Foundation**

Thorn's Safer and the Internet Watch Foundation (IWF) appear in Anthropic's child safety guidance for developers as examples of detection and blocking services. Safer is a widely deployed option that provides hash-matching against known child sexual abuse material (CSAM), plus classifiers for novel material and grooming signals. The IWF offers its member companies a suite of services for detecting, blocking and responding to CSAM on their platforms, including hash lists and a URL blocklist. Anthropic neither requires nor endorses either one.